Among the features unlocked by `managed-agents-2026-04-01` are six pieces of Claude Managed Agents, a beta product on Claude Platform: Agents, Environments, Sessions, Events, Session Resources and Session Threads. An Agent is a persisted config holding the model, system prompt, tools, MCP servers and skills, and a Session references an Agent and streams events back to the client. None of the six has a separate header; this one value enables them all.